**I exported my access token for the CMEK Admin API calls, but the SDK seems to be sending my API key. I assumed the token would win. What's happening?**

The precedence is the opposite of what you assumed. When `ANTHROPIC_AUTH_TOKEN` and `ANTHROPIC_API_KEY` are both set, the SDK and the `ant` CLI send the API key.

The Admin API calls for a customer-managed encryption key (CMEK) on Claude Platform need an access token with the `org:admin` scope. Put that token in `ANTHROPIC_AUTH_TOKEN` and remove the other variable from the environment:

```bash
export ANTHROPIC_AUTH_TOKEN="<access-token>"
unset ANTHROPIC_API_KEY
```

In that environment, a Python client built with `anthropic.Anthropic()` sends the access token.